Priya runs a solo regulatory practice and comes back from two weeks away unsure which engagements are open and which one she left selected. The regulatory-legal plugin in Anthropic's claude-for-legal repository answers this through its matter-workspace skill, which keeps each client engagement (a "matter") in its own folder. She runs:

```
/regulatory-legal:matter-workspace list
```

The skill tells Claude to enumerate `matters/*/matter.md` and take each matter's status from that file's front-matter or first few lines. Claude then prints a table with these columns:

| Slug | Client | Matter type | Status | Opened | Active |
|---|---|---|---|---|---|

The slug is the matter's short lowercase, hyphenated name. An asterisk (`*`) marks the matter that is currently active. If Priya has closed any matters, the ones under `_archived/*` appear below a separate "Archived" heading.